**Cloud KMS API, admin rights and audit logs for CMEK**

The Cloud KMS API is one of several things that must be ready in Google Cloud before a key is created for Claude's customer-managed encryption keys (CMEK), and it has to be turned on. The operator needs `roles/cloudkms.admin` or an equivalent, covering the creation of key rings and keys and the setting of IAM policy on them. Cloud KMS Data Access audit logs, both Data Read and Data Write, must be switched on as well, since they are off by default and Cloud Logging records Anthropic's use of the key only through them.